**Events where exit 2 only shows stderr to the user**

`SessionStart`, `SessionEnd`, `SubagentStart`, `CwdChanged`, `FileChanged`, `PostCompact`, and `PostModelSwitch` are Claude Code hook events that exit code 2 can't block; it only shows stderr to the user. After exit 2 from `SessionStart`, `SubagentStart`, or `PostModelSwitch`, the session or subagent proceeds. If the hook is synchronous, its stderr appears under a `<hook name> hook failed` notice in the terminal transcript, or in the subagent's transcript for `SubagentStart`.